The legal-hold skill in Anthropic's `litigation-legal` plugin states that preservation duties vary materially by forum. Federal common law, via Zubulake, Residential Funding and Rule 37(e), differs from state practice. States differ among themselves on trigger timing, scope, sanctions and spoliation remedies. In some matters, regulatory obligations such as SEC Rule 17a-4 and HIPAA overlay the civil rules. The trigger, scope and sanctions exposure in the skill's draft are therefore a starting-point read, to be confirmed with counsel before issuing, refreshing or releasing.